A furniture retailer's support agent, built on the Claude API, has a tool for checking delivery status. After a developer rewrote the tool's description, the eval score rose, and her manager asks how she knows the rewrite is responsible.

The answer comes from a rule of eval hill-climbing (improving a Claude app in rounds against a fixed eval): every score delta should be tied to a mechanism. Two kinds of evidence serve. One is a shift in how often the tuned mechanism engaged, so she compares how frequently the delivery tool was called before and after the rewrite. The other is specific flips in the traces, so she lists the train cases that went from failing to passing and checks that the tool call is what turned them.

If neither shows up, she distrusts the delta, since it is then as likely noise or a measurement artifact as an improvement.